**First steps before a first release**

Lucía, a graduate student in marine biology, has put together a dashboard of tide measurements for her lab. The code sits on her machine, and nothing connects it to the lab's hosting on Vercel yet. She asks a labmate which step comes first when working from Claude Code.

The answer is the setup command in the Vercel plugin for Claude Code:

```
/vercel-setup
```

The `/vercel-setup` command does two things. It initializes the Vercel CLI, which is Vercel's command-line tool, and it links her project. Streamlined project setup with environment variable management is one of the plugin's key features, and the plugin handles Vercel CLI authentication and project linking automatically.

The plugin's other two commands serve later stages: `/deploy` pushes the application to production, and `/vercel-logs` fetches and analyzes deployment logs.